The maintainability dimension of the code-review skill in Anthropic's Engineering plugin (anthropics/knowledge-work-plugins) covers five points: naming clarity, single responsibility, duplication, test coverage, and documentation for non-obvious logic. It is the last of the four review dimensions that the skill lists, following security, performance and correctness. The documentation item is specifically about logic that is not obvious.